Keeping an exported shell `AWS_REGION` from replacing the Makefile's target region takes three changes, according to LEARNINGS.md in Anthropic's archived riv2025-long-horizon-coding-agent-demo repository. The README should tell deployers that they must `unset AWS_REGION` or override it each time they call `make`, as in:

```bash
make deploy-infra AWS_REGION=<REGION>
```

The line `export AWS_REGION` should come out of the top level of the Makefile. The target region should live in an internal variable that is not exported and is handed over explicitly only where required, for example `CF_REGION`.